**Since the teacher only ever sees the Word documents, Claude should tidy up by deleting the extra files after rendering a lesson plan, shouldn't it?**

No, they have to stay. The `k12-lesson-plan-creation` skill in anthropics/k12-teacher-skills tells Claude to render straight into `$OUTPUT_DIR`, the output directory, and to leave everything that `scripts/render_all.sh` writes in place. That includes the `.html` and `lesson.json` working files created next to the `.docx` files. The skill's reason is that later revision turns re-render from the working files, even though the teacher sees only the Word documents.